**Decision Guide: Which Tools to Connect to the Design Plugin**

Connecting tools to the Design plugin in `anthropics/knowledge-work-plugins` is optional. Each of its commands and skills runs standalone from a description, a pasted screenshot or a pasted transcript. MCP connectors, which link Claude to outside tools, make it "supercharged," in the README's word. The choice depends on the work you do.

**If you write specs for developers,** connect a design tool such as Figma. The `/handoff` command can work from a description or screenshot, but the Figma MCP supplies exact measurements and tokens. A design tool connection lets the plugin pull designs, inspect components and access design tokens.

**If you write interface text,** connect a knowledge base such as Notion, which brings in brand guidelines, design principles and a research repository. For `/ux-copy`, it adds brand voice guidelines to the context that you describe.

**If you analyze research,** connect a user feedback tool such as Intercom or Productboard for raw feedback, feature requests and NPS data. The `/research-synthesis` command can then pull raw data instead of relying on transcripts that you paste in.

**If usage data should inform your decisions,** connect product analytics such as Amplitude or Mixpanel, which supply usage data for research synthesis and design decisions.

**If you follow designs into implementation,** connect a project tracker such as Linear, Asana or Jira to link designs to tickets and track implementation.

The tools named in these five categories are examples. The plugin's `CONNECTORS.md` file holds the full list of supported integrations.